The Didit MCP server's Claude marketplace listing shows six tools for blocklists, allowlists and lists. Three are blocklist tools, one is an allowlist tool and two are list tools. Didit is an identity verification and fraud screening plugin, and MCP is the Model Context Protocol. The six tool names are:

```
didit_blocklist_add
didit_blocklist_get
didit_blocklist_remove
didit_allowlist_add
didit_lists_create
didit_lists_delete
```